A messy process described out loud can end up on a board with related ideas clustered, steps sequenced, and dependent items linked to one another. Claude does this organizing when you dictate unsorted thoughts into Claude Whiteboards, which is in beta. The same approach works for a rough plan or a list of options you are weighing, and you can type or sketch instead of speaking.